Finishing a feature costs Jonas, a full-stack developer, another afternoon. He commits, pushes, opens a pull request, and then keeps refreshing the page to answer reviewer comments and repair failing checks.

The `/ship [level] [pr] [+bot]` skill bundled with Claude Code takes over that sequence. It commits and pushes his work where it can. If the branch has no pull request, it opens one on GitHub, GitLab, Bitbucket, or Azure DevOps. It then reviews the change. Afterward Claude watches the pull request in that session and pushes fixes for review feedback and failing checks.

```
/ship
/ship stop
```

The arguments are optional, so the first line is enough to begin. Because Claude keeps pushing fixes during the watch, Jonas runs `/ship stop` to end it when he wants to handle the pull request himself.